**Q: I'm an advisor and fairly new to using Claude, so bear with me. If I add Vanguard Advisor Tools and I'm trying to work toward a target portfolio, what information actually comes back?**

According to its Claude marketplace listing, the Vanguard Advisor Tools connector returns detailed model portfolio data when it is given a need to solve for a target portfolio. The listing names four kinds of data that are included: expense ratios, asset class, start date and portfolio characteristics.

All of it concerns Vanguard's model portfolios, and the scope is limited to publicly available US model data. The listing says the purpose of returning this detail is to let advisors research and compare solutions. It also notes that third-party tools are provided for informational purposes only and do not constitute investment advice.